**Messages show no mod style, or keep a different font**

Two symptoms in the Claude Desktop app's Code tab can come from the user's settings rather than from a bug in a Claude Code mod. When messages carry none of the mod's style, check whether higher contrast is enabled, both in the app and at the operating system level. When messages ignore the font that the mod chose, check for an accessibility font like OpenDyslexic, which messages retain. Both are accessibility settings, and switching them off lets the entire style passed to `$.theme.set` appear.